**Getting a reply from Claude without an @-mention**

Someone posts a question Claude could answer, or describes a task Claude could take on, and nobody tags Claude. Claude can still respond, provided automatic replies are on for that channel. It notices such messages because it reads the channel continuously, and it judges message by message whether to step in. In Claude Tag, this behavior is governed by the proactivity controls.